**Who can get a token for flagged messages, and how far it reaches**

A reviewer on Claude Platform who wants to read the messages behind a Safety Case through the beta Safety Cases API gets an access token for that purpose, and must hold the admin role in the Claude Console organization to do so. Obtaining the token for a single workspace doesn't confine it there, because it covers every workspace in its organization. The scope to request for this token, within Anthropic's Compliance API, is `flagged_messages:read`.